An eval that covers a different workload, a user interested in a single tweak, or a measuring budget that is neither approved nor close to approval: any one of these sends Claude API latency work toward trying one change. The larger method is reserved for projects whose eval covers the workload, whose user wants many changes compared, and whose budget for measuring is approved or nearly so. Those conditions define when the measured search applies.